**What Claude Agent SDK sessions persist, and what they don't**

Sessions in the Claude Agent SDK persist the conversation: the prompt, tool calls, tool results, and responses from an agent's run. They do not persist the filesystem. A session is therefore not a snapshot of the files the agent edited. For snapshotting and reverting the file changes an agent made, the Agent SDK has a separate feature called file checkpointing.